For a university project, Hyun-woo is writing his first Linux program that joins a Zoom video session. He has the pieces, but he does not know whether to connect first or set up his event handlers first.

According to the Video SDK Linux preflight runbook in the Zoom plugin, part of Anthropic's knowledge-work-plugins repository, a Video SDK session follows this lifecycle order:

1. Initialize the SDK client/context and register event listeners.
2. Generate or fetch the session token from the backend.
3. Join the session and establish media streams.
4. Handle participant, media and control events during the active session.

Listeners are registered in the first step, ahead of both the token and the join. The order has practical weight, because the runbook names a listener binding or order issue as one likely cause of stuck media state. Hyun-woo moves his listener registration into initialization.